A news archive agent on `claude-fable-5-2` runs long chains of searches. Sometimes a response ends with a note-like block that no tool call follows, and the developer's parser, which expects a call after each note, crashes.

Normally a progress update (beta) is a `thinking` block that comes right before the tool call it introduces. Early stops are the exception. A response can stop on `max_tokens`, `model_context_window_exceeded` or `stop_sequence` shortly after a tool call or result. Its last block can then be a progress update that stands in for the unfinished work.

The parser should allow a trailing `thinking` block when the response ended for one of those three reasons. The block is possible in these cases and not guaranteed. With Resumable Messages turned on, the response has no such block.